The `data` object of a user profile event (Claude API organization webhooks beta; Anthropic doesn't send these events) holds the event `type`, the profile's `id`, an `enforcement_action_id` starting with `enac_`, and `organization_id`. The envelope adds `"type": "event"`, an event `id`, and `created_at`. Neither the action nor the profile is included.

```json
{
  "type": "event",
  "id": "whe_4f2a9c1e7b3d5a8f0e6c2b9d1a7f3e5c",
  "created_at": "2026-10-15T17:02:41Z",
  "data": {
    "type": "user_profile.enforcement_action_opened",
    "id": "uprof_011CZkZCu8hGbp5mYRQgUmz9",
    "enforcement_action_id": "enac_011CZkZEq4TnWb7xLfRgPm2v",
    "organization_id": "org_011CZkZBj9RsYd3wNcHvKq6t"
  }
}
```